**Q: How did Anthropic pitch Claude Opus 4.7 for coding when it came out? What was supposed to be better than Opus 4.6?**

In its April 16, 2026 article "Best practices for using Claude Opus 4.7 with Claude Code", Anthropic called Claude Opus 4.7 its strongest generally available model to date for coding, enterprise workflows and long-running agentic tasks. The company named four improvements. Opus 4.7, it said, handles ambiguity better than Opus 4.6, is much more capable at finding bugs and reviewing code, carries context across sessions more reliably, and can reason through ambiguous tasks with less direction. These are Anthropic's own claims, and "strongest to date" describes its generally available models as of April 16, 2026.